**Both live under `/v1/compliance`, so same managed policy?**

*I assumed that whichever managed policy gives the Activity Feed on Claude Platform on AWS also gives Safety Cases. They share a URL prefix, after all.*

The shared prefix doesn't carry over to IAM. `ListComplianceActivities`, which reads the Activity Feed (the organization-wide audit log), is included in any managed policy that has the `List*` wildcard. The Safety Cases actions, used to review messages flagged by automated safety monitoring, are included only in `AnthropicFullAccess`.

The action names explain the gap: three Safety Cases actions start with `Reveal` and one starts with `RespondTo`. `Get*` and `List*` don't match them in an `Allow` statement, and they don't match them in a `Deny` statement either. In a custom policy, name the Safety Cases actions rather than relying on those wildcards.